**The `/zoom/events` suffix in Zoom Rivet**

`/zoom/events` is the endpoint suffix that Zoom Rivet requires for webhook callbacks, according to the sample validation in the Rivet SDK skill of the partner-built Zoom plugin for Claude.

```
/zoom/events
```

The skill lists this requirement among the lifecycle patterns that it confirmed across Zoom's Rivet repositories, which include `zoom/rivet-javascript-sample` and `zoom/rivet-javascript`.